Best men and maids of honor use Tomás's wedding-toast writer, a small Python program. He wants them to watch the draft appear as Claude Opus 5.6 writes it, and he wants a line at the bottom showing how many tokens (the units in which output is counted) the draft used.

One streaming call in the Claude API Python SDK covers both goals. Inside the `with` block, the `text_stream` loop prints text as it arrives. After the loop, still within the block, `get_final_message()` returns the full message, including its usage.

```python
with client.messages.stream(
    model="claude-opus-5-6",
    max_tokens=64000,
    messages=[{"role": "user", "content": "Hello"}]
) as stream:
    for text in stream.text_stream:
        print(text, end="", flush=True)

    final_message = stream.get_final_message()
    print(final_message.usage.output_tokens)
```

Tomás replaces `"Hello"` with the toast request. The `flush=True` argument makes each piece show immediately.